The link limit in the Verification Portal restricts how many accounts or projects you can link for Claude user profiles. A link ties an AWS account on Amazon Bedrock, or a Google Cloud project on Claude Models on Google Cloud (Google managed), to the organization that creates your user profiles. After you reach the limit, contact your Anthropic account team to link more. Don't send user profile IDs from an account or project until it is linked.